**Q: What does the hematologic template in Anthropic's clinical-trial-protocol skill do about neutropenia?**

In this anthropics/healthcare skill's template table, Grade 3 neutropenia (absolute neutrophil count, ANC, 0.5-<1.0 × 10^9/L) is held until ANC ≥1.5 × 10^9/L. Dosing restarts at the same level if recovery takes ≤7 days, or one level lower if longer. Grade 4 (<0.5 × 10^9/L) is held to the same threshold and reduced one level.

Febrile neutropenia calls for holding, hospitalization and broad-spectrum antibiotics until the participant is afebrile for 48 hours and ANC is ≥1.5 × 10^9/L. The dose then drops one level, with G-CSF prophylaxis considered, and a second occurrence despite G-CSF means discontinuation. The skill's protocols are preliminary and are not medical advice.